**Stop sequence example: counting to 10**

The stop sequence `"5"` ends Claude's response as soon as that string is generated. The Claude with Amazon Bedrock course on Claude Academy demonstrates this in Python with two of its helpers: `add_user_message` adds the request to the list, and `chat` sends the list to Claude on Amazon Bedrock.

```python
messages = []
add_user_message(messages, "Count from 1 to 10")

chat(messages, stop_sequences=["5"])
```

The result is "1, 2, 3, 4,", which stops before including the "5".